**The optional `type` field in a Managed Agents toolset entry**

`type` on a `configs` entry of `agent_toolset_20260401` is optional when you send a request to Claude Managed Agents (beta). The server infers it from `name`, and every response includes it. Although the Claude SDKs type entries per tool, that typing leaves the serialized JSON unchanged. If a request's entries set only `name`, `enabled`, and `permission_policy`, it is valid whether `type` is present or absent. This JSON leaves it out:

```json
{
  "type": "agent_toolset_20260401",
  "configs": [
    { "name": "web_fetch", "enabled": false }
  ]
}
```